**Which Claude plugin calls itself a recruiting platform?**

Someone browsing the Claude marketplace on claude.com for hiring software will find an entry with the tagline "The AI platform for recruiting." That phrase is the self-description of Metaview. The marketplace presents Metaview among its plugins, and the page offers an "Add to Claude" option for bringing it into Claude.